A settlement, a dismissal, a judgment, a withdrawal or a consolidation each gives counsel an outcome to put on record for a litigation matter. Needing to record any of these is a stated trigger for one skill in Anthropic's claude-for-legal repository, as is asking to close a matter or remarking that a matter "is done". The skill meant for these cases is matter-close, part of the litigation-legal plugin.